**First time reviewing an eval for an app built on the Claude API. My draft notes say things like "grading seems off in places". Is that detailed enough?**

It isn't, because the author has nowhere to start looking. A finding becomes actionable when it cites specific evidence: the file, the function, the case ID or the transcript line.

Compare two versions of a stale-label finding. "Case 14's expected answer looks stale - the library changed its default in v3" is actionable, since it names the case and the reason. "Some labels may be stale" is not. Rework your grading note the same way: point to the grader function you mean, or to the case ID and transcript line where the grade looked wrong.